Download Eligibility List, an endpoint of the Claude API's beta User Profiles API, downloads the file of one version of an eligibility list. Only platforms that Anthropic has approved for this can call it.

```
GET /v1/user_profiles/eligibility_lists/{eligibility_list_id}/content
```

After downloading, the caller should compare the copy's length with the version's `file.size_bytes` and the copy's SHA-256 with `file.sha256`. If either one differs, the caller should download the file again.